# Decision guide: `ro` mode or file permissions on a Claude Desktop SSH host

In a Claude Desktop SSH remote session, Claude Code runs on the remote host. An administrator can protect a folder there by setting `mode` to `ro` on its `allowedWorkspaceFolders` entry, or by using the host's file permissions.

**To keep Claude's file tools from editing, use `ro`.** Claude Desktop 2.31226.0 or later then hands Claude Code on a Linux or macOS host permission rules that deny edits under the path; older versions allow the folder but leave it writable. Where the rules apply, the file tools won't create or modify a file there, and bypass permissions mode doesn't lift the refusal. A writable entry placed inside a read-only one stays read-only for these tools.

**To cover Claude's Bash tool as well, use `ro` on a host where Claude Code's sandbox runs.** The sandbox blocks those shell commands from writing under the path. It may miss a folder listed through a symbolic link, so give the real path and keep the folder outside writable entries. Commands in `sandbox.excludedCommands` aren't covered, and neither is a path containing a double quote or one of `* ? [ ] ( ) { } | +`.

**To guarantee that nothing changes, use file permissions that deny the SSH user write access.** The `ro` rules check only what Claude does, not the SSH user or other programs under that account. The session's terminal can still write, including commands that Claude runs there. So can MCP servers on the host, hooks from the host's Claude Code configuration, hooks of copied plugins, mods in plugins installed on the host, and shell commands where no sandbox runs. Claude Desktop and Claude Code can also create git worktrees inside the folder.